A tech lead reviewing a junior colleague's custom video app sees that the camera never starts, yet no error appears. She suspects the setup calls are in the wrong sequence and wants the correct one to compare against.

The `build-zoom-video-sdk-app` skill in the Zoom plugin for Claude, in Anthropic's knowledge-work-plugins repository, says the Zoom Video SDK has a strict lifecycle and that violating it causes silent failures. The order is create, initialize, join, get the stream, start media:

```javascript
const client = ZoomVideo.createClient();
await client.init('en-US', 'Global', { patchJsMedia: true });
await client.join(topic, signature, userName, password);
const stream = client.getMediaStream();
await stream.startVideo();
await stream.startAudio();
```

Because a wrong order fails silently, she checks the code against these five steps line by line, paying particular attention to step four, which works only after joining.